**Update External Storage (Claude API, beta)**

Update External Storage is the Claude API endpoint that renames External Storage or clears its name. External Storage is a bucket that an organization registers from its own cloud account. The route in the beta reference is:

```
POST /v1/organizations/external_storage/{external_storage_id}
```

The operation works in any status.